**Containers and virtual machines as homes for a bash tool session**

A container or a virtual machine is an isolated environment, and the Claude API bash tool's session should run inside one. The session is the persistent bash process that the application keeps alive to execute the commands Claude requests. Within that environment, the process should run as the least-privileged user that can do the work. Command validation alone doesn't replace this: a simple allowlist check catches obvious mistakes, while isolation of the whole session is the real control.